**Claude reads my Agent Skill's files in a weird order and skips a link. Model problem?**

Treat both as feedback on the Skill itself. An Agent Skill consists of a main `SKILL.md` file and any additional files it points to, which Claude reads only as needed, so its reading path reflects how you organized things.

When Claude opens the files in a sequence you didn't anticipate, the structure might be less intuitive than it seemed when you wrote it. When Claude fails to follow a reference to an important file, say `reference/guide.md`, the link might need to be more explicit or placed more prominently. The two symptoms point to different fixes: an odd reading order suggests reviewing the layout, and a skipped reference suggests strengthening the pointer.